To keep suggestions realistic, a knitting app rebuilds its JSON output schema for every user, filling an `enum` with the yarns that person owns. One afternoon requests begin failing with a 429 `rate_limit_error`, including requests from the home screen, whose schema never varies.

The error code is `schema_compilation_rate_limit_exceeded`. Structured outputs on the Claude API compile each JSON output schema before Claude runs, and an organization has a limited share of compile time. Sending many different schemas is one way to exhaust it. After that, even a previously compiled schema, like the home screen's, can be rejected.

There are two remedies: retry later, or send fewer different schemas, here by sharing one schema across users. On Amazon Bedrock and Claude Models on Google Cloud (Google managed), this case arrives as a 529 error. A 529 `overloaded_error` caused by the API being busy compiling schemas calls for retrying later.